Choosing tools, ordering tasks, and deciding when to stop are all left to the agent when it is fully autonomous. Some tasks instead call for a defined overall path with checkpoints and limits, in which each step can still draw on an agent's reasoning and tool use. Anthropic's March 2026 article on agent workflow patterns calls that arrangement a workflow, and describes it as shaping where and how autonomy is applied, with dynamic behavior permitted within the boundaries, rather than replacing autonomy.